`ena-database` is a pre-built Python skill in Anthropic's Claude Science app that, if enabled, retrieves raw sequence data from the European Nucleotide Archive by accession, including FASTQ reads, assemblies and sample metadata. In the same genes, variants and annotation group, `harmonizome-database` uses Harmonizome to ask what a gene is associated with across 170+ functional genomics resources at once.